# Questions from gateway operators about Claude Code errors

These answers are for teams that route Claude Code through an LLM gateway by setting `ANTHROPIC_BASE_URL`.

**Will clients with the retry watchdog keep retrying against our spend cap?**
`CLAUDE_CODE_RETRY_WATCHDOG` makes unattended sessions persist through `429` and `529` capacity errors. From v2.1.239, however, Claude Code stops retrying a request outside fast mode when the `429` is for a gateway spend cap that resets on a schedule. A `429` for a usage-credit spend limit is treated the same way.

**Does the watchdog respect a header that says not to retry?**
From v2.1.311 it does, for requests outside fast mode. A `429` or `529` bearing this header ends the retries:

```text
x-should-retry: false
```

Claude Code retries anyway if the API couldn't check the user's usage credits.

**What do users see when our load balancer serves an HTML error page?**
They see the status code with the page's title, for instance `API Error: 502 Bad Gateway`. With no title, the status code's standard name takes its place. Users on versions before v2.1.281 saw the title without the code, or the page's raw markup when a title was missing.

**Why might every request fail with a 500-type error?**
One thing to verify is tool search. Claude Code's default requests include `defer_loading` tool fields, `tool_reference` blocks and the `anthropic-beta` header that enables them, and the gateway and its upstream both have to accept these. Before v2.1.304, clients behind a gateway had tool search off unless `ENABLE_TOOL_SEARCH` turned it on.